**My long-running agent relies on compaction. I figured only people on old models had to revisit it for Claude Opus 5.6. True?**

No, this one is independent of your starting model. Any application that uses compaction should leave room for long summaries when it moves to Claude Opus 5.6. That covers recent models such as Claude Opus 5.5 and Claude Sonnet 5.6 as well as older ones such as Claude Opus 4.1.

The only condition is whether you use compaction, so applications without it can skip the step. For your agent, check in a development environment that a long summary fits before you move production traffic.